**Q: Must I send a version header when updating an org API key on the Claude API? Which value?**

It isn't mandatory. The beta Update API Key endpoint, `POST /v1/organizations/api_keys/{api_key_id}`, which renames an organization's API key or changes its status, accepts a header called `anthropic-version`. It is a string and it is optional for this endpoint. Anthropic's reference curl call for the endpoint does include it, with the value `2026-10-21`. If you want your request to match that call, add this line to your curl command alongside the `Content-Type: application/json` and `Authorization: Bearer` headers:

```bash
-H 'anthropic-version: 2026-10-21'
```